**Q: My Zoom General App only handles meetings, with no webinars at all. I think I can tick just the two meeting RTMS events and skip the webinar ones. Is that correct?**

Yes. According to the RTMS webhooks reference in the partner-built Zoom plugin (anthropics/knowledge-work-plugins), a Zoom Marketplace General App selects `meeting.rtms_started` and `meeting.rtms_stopped` in its event subscription, and adds the webinar pair only if it uses webinars. Searching "rtms" in the subscription turns up these choices:

- `meeting.rtms_started`
- `meeting.rtms_stopped`
- `webinar.rtms_started` (if using webinars)
- `webinar.rtms_stopped` (if using webinars)

Each "started" event is sent when the RTMS stream is ready, and each "stopped" event is sent when the stream ends. An app that covers both meetings and webinars selects all four.